A crossword publisher's config file has a setting called `retries: 50`, left over from a home-made loop that asked an agent to fix clue sheets again and again. The developer wants to hand that loop to the platform and needs to know which settings carry over.

In Claude Managed Agents (beta), the `user.define_outcome` event replaces the loop. Its `description` states the task, such as "Build a DCF model for Costco in .xlsx" in a finance app. Its `rubric`, the markdown criteria that a grader scores the work against, is required. Its `max_iterations` is optional, defaults to 3, and has a maximum of 20, so 50 does not transfer.

```json
{
  "type": "user.define_outcome",
  "description": "Write clues for Saturday's grid in .xlsx",
  "rubric": { "type": "file", "file_id": "file_01..." },
  "max_iterations": 20
}
```

Omitting the last field gives the default of 3.